Building a dining table takes a hobbyist weeks of back-and-forth with a woodworking assistant. Its developer wants the backend itself to pick the moment the chat gets condensed, and needs a rule for it.

With on-demand compaction on the Claude API (beta, header `compact-2026-09-04`), that choice belongs to application code. A request with `"compaction": {"type": "summarize"}` can follow any completed turn, on a supported model such as `claude-haiku-5-5`.

The usual rule starts from an estimate of how large the next request will be. One way is to add `input_tokens` and `output_tokens` from the last response's `usage`, plus `cache_read_input_tokens` and `cache_creation_input_tokens` when prompt caching is in use. Another is to send the same messages to the token counting endpoint. The developer compares the estimate with a limit of their own, set below the model's context window, because the conversation must still fit that window when it is compacted.